**Archiving a Remote Control session in Claude Desktop**

Archiving a session in the Claude Desktop Code tab also hides it on your other devices. A local or SSH session that Remote Control has connected appears in the session list at claude.ai/code and in the Claude apps on devices signed in to your claude.ai account. When you archive the session in Desktop, Desktop archives its Remote Control copy too, and the session leaves the default session list on those devices.